**Q: I already approved a destructive command earlier in this Claude Code session, and auto mode blocked the same command when Claude tried it again. Do I really have to approve it every time?**

You might. An approval you give in conversation covers a single destructive action. If Claude repeats that action later, the auto mode classifier (the model that reviews actions instead of prompting you) can block it a second time, unless you granted the approval as standing.

When the action is a routine pattern in your work, add it to the `autoMode.allow` setting. That saves you from approving it one action at a time.